What goes to the top of the list when you learn that a credential for your Claude Enterprise MCP tunnel was exposed in the same week that a certificate authority is due for replacement? The replacement, the reminders and the renewal checks all wait. The order is unchanged for a tunnel still on research preview in claude.ai. The task that precedes everything else is the response to the leaked credential.